A safety fix can still cost a live Claude conversation its reasoning. Untrusted text is safer in a `tool_result` block, yet removing a file or stored memory from the opening message or from `system` changes the history, and all thinking produced earlier becomes invalid. Observed on the Claude API on 2026-12-16, the result was a 400 when `thinking.block_binding.prefix_mismatch_behavior` was `"error"`. For new conversations the answer is to start with the `tool_result` form, so nothing has to be taken out later.